The head of a small market research team is drowning in open-ended answers. His analysts run studies in Listen Labs, and turning the qualitative findings into a coherent summary takes them a long time. He wants to know whether anything in the Claude marketplace is meant for this job.

The Listen Labs plugin is presented for that purpose. Its marketplace listing invites users to "Make Listen Labs a native part of your research workflow" and calls it "an AI-powered research assistant that helps you synthesize qualitative findings faster, with deeper insight." The gains in speed and depth are the listing's own claims. In concrete terms, the plugin lets a user browse Listen Labs studies, pull response data, review study designs, and surface analysis insights directly from Claude. To try it, he follows the listing's "Add to Claude" link.